A stationery retailer is opening a Japanese storefront, and the developer is cloning the European gift-recommendation service, which calls Claude Opus 5 on Amazon Bedrock as `eu.anthropic.claude-opus-5`. She plans to swap the first two letters for Japan's.

Claude Opus 5 doesn't take that prefix. In an inference profile ID, the part before the first period controls AWS's cross-region routing, and three models take `global`, `us`, `eu` and `au` but not `jp`:

- Claude Opus 5: `anthropic.claude-opus-5`
- Claude Opus 4.6: `anthropic.claude-opus-4-6-v1`
- Claude Sonnet 5: `anthropic.claude-sonnet-5`

She has two options. Keeping the same model means passing another of its prefixes, such as `global.anthropic.claude-opus-5`. Keeping `jp` routing means choosing a model that takes it, such as Claude Opus 5.5 through `jp.anthropic.claude-opus-5-5`. AWS's Anthropic model cards show whether `jp` has since been added.